`/mcp reconnect` is the step that an already running Claude Code session needs after you authorize a claude.ai connector through the link from `claude mcp login`. A session started after the authorization is different: it connects to the connector with no further step. If you're driving the running session over Remote Control from the Claude mobile app or the web, the `reconnect` subcommand works there when the session runs in an interactive terminal.

```text
/mcp reconnect claude.ai Slack
```